Step 3 of the weekly-brief command, part of the partner-built Common Room plugin in Anthropic's knowledge-work-plugins repository, covers research. For each external meeting, the command tells Claude to run account research and contact research on the attendees, and to run them in parallel. External meetings here are calls with customers, prospects or partners, and the research comes before the final briefing is compiled.